**How to prepare documents for a `/chronology` run**

The `/chronology` skill in Anthropic's litigation-legal plugin (GitHub repository anthropics/claude-for-legal) builds a matter timeline from the documents it can reach. Some preparation depends on MCP connectors, the integrations configured in the user's environment.

1. **Gather loose files.** PDFs, emails in .eml format, .docx and .txt files need no connector, since the skill reads them directly.
2. **Check email access.** With an authenticated MCP connector, Gmail and Outlook archives are queried by date range together with counterparty or key terms. Lacking one, export the relevant threads to a folder.
3. **Check eDiscovery access.** Everlaw, Relativity, DISCO and Aurora are pulled by custodian and date range if a connector is available. If none is, provide an export.
4. **Choose a privilege posture.** Selecting B-mixed, for documents that are mixed or not yet screened, is the only choice that puts `priv: ok`, `priv: flag` or `priv: review` on each entry. Expect `priv: ok` to be applied narrowly. It is reserved for confidently non-privileged material with no plausible privilege theory, such as filings, regulatory correspondence, public documents and counterparty communications that don't involve the client's counsel. The skill tells Claude never to silently conclude that a subjective privilege test isn't met.
5. **Be ready to answer if coverage looks thin.** The skill offers four options: point it at more sources (Bates range, folder, mailbox), try a different MCP connector if one is configured, search the web for public-record events in the window, or stop and note the gap. Web results arrive tagged `[web search — verify]` and should be checked against a primary source before they are relied on.